A freelance translator finds that her Claude Cowork session refuses to open. Someone has mentioned a plugin that might help, and she wants to know what is inside it and whether her symptom is one that it covers.

The plugin is Cowork Session Fixer, from the Claude marketplace, and its "What's included" list shows a skill named `fix-stuck-session`. According to its description, the skill fixes the "RPC error: process with name already running" bug in Claude Cowork. The description also says when the skill applies: it is to be used when a user reports symptoms such as "process already running", "RPC error" or "session won't load". Her complaint matches the third phrase, so `fix-stuck-session` is the component meant for her situation. The plugin's stated method is to detect orphaned session processes and clear them.